Suppose a volunteer program moves its training to a 6-week schedule. The user can tell Claude to "update the training timeline in the onboarding guide to reflect the new 6-week schedule", and should then check the other materials too. The reason is that Claude's volunteer documents refer to one another: handbook wording appears in the templates, the tracker follows the defined roles, and those roles are named in the onboarding guide. Claude Academy's tip for this is called maintaining consistency across documents.